**Counting shared conversations**

A training lead at a logistics company asks colleagues by email whenever he wants to know which Claude conversations they have shared. The replies are slow and incomplete, so he asks the company's developer, Tomás, for something automatic.

Tomás turns to the Compliance API, whose activity feed logs `claude_chat_snapshot_created` when a user creates, or shares, a chat snapshot:

```
GET /v1/compliance/activities?activity_types[]=claude_chat_snapshot_created
```

Two string fields are required on this activity type. `claude_chat_snapshot_id` identifies the snapshot, and `claude_chat_id` identifies the conversation. Because both are present on every creation record, Tomás can store them as a pair and report which conversation each shared snapshot came from. He keeps paging until `has_more` is `false`, since a page can hold fewer than `limit` activities while more remain.